**I assumed both rate limit endpoints in the Claude Admin API take the same filters. How do I narrow a workspace's limits to one model?**

They don't share that filter. In the Rate Limits API, `model` is supported only on the organization endpoint, `/v1/organizations/rate_limits`. The workspace endpoint, `/v1/organizations/workspaces/{workspace_id}/rate_limits`, doesn't accept it.

Filter on your side instead, using each entry's `models` list. In the Python SDK:

```python
import anthropic

client = anthropic.Anthropic()

for entry in client.organization.workspaces.rate_limits.list(
    "wrkspc_01JwQvzr7rXLA5AGx3HKfFUJ"
):
    if entry.models and "claude-opus-4-7" in entry.models:
        for limit in entry.limits:
            print(limit.type, limit.value)
```

If the model's group isn't in this overrides-only response, the workspace inherits the organization's limits for that group.